**What should I expect, in order, from a streamed Claude Opus 5.6 response with `display: "summarized"`?**

*New to streaming. I'm sketching my loading states and need to know what arrives when.*

Plan for three stages on Claude Opus 5.6, and the same ones on Claude Sonnet 5.6. First comes a pause with no text while Claude reasons. Next, after the reasoning in the `thinking` block ends, its summary arrives in `thinking_delta` events like this one:

```sse
event: content_block_delta
data: {"type":"content_block_delta","index":0,"delta":{"type":"thinking_delta","thinking":"Compare both orders, then add tax."}}
```

Then the rest of the response streams as usual. Only the summary is delayed: progress updates, which come in thinking blocks of their own, still stream normally. Your loading state needs to cover the pause before the summary, and events with no text can arrive during it.